On a throwaway test machine, Mei wants Claude Code to run a long migration experiment with no questions at all. She also has a short list of commands she has forbidden, and she wonders whether turning off the questions wipes out that list.

It doesn't. With Claude Code's `permissions.defaultMode` set to `"bypassPermissions"`, new sessions run everything without asking. Permission rules, however, layer on top of every permission mode, so her `deny` rules still block matching calls even in `bypassPermissions`.

The value doesn't take effect from project or local settings (before v2.1.257 it took effect from any file), so Mei sets it in `~/.claude/settings.json`:

```json
{
  "permissions": {
    "defaultMode": "bypassPermissions"
  }
}
```

Cloud sessions don't honor this value from the key. An organization can also turn the mode off by setting `permissions.disableBypassPermissionsMode` to `"disable"`, typically in managed settings.